**How a subagent's requests reach your client in Claude Managed Agents**

Claude Managed Agents (beta, header `managed-agents-2026-04-01`) gives every agent in a multiagent session its own session thread. The session-level event stream at `/v1/sessions/{session_id}/events/stream` is called the primary thread, and it carries a condensed view of the activity on all threads.

A subagent sometimes can't continue without your client. It may need permission to run a tool call, or it may need the result of a custom tool. In both cases the server cross-posts the event to the primary thread, and the `session_thread_id` field tells you which thread the request came from.

Two situations make a tool call require your permission. The first is the `always_ask` permission policy. The second is the `auto` policy, in the case where the server reaches no determination about the call.

A waiting subagent shows up on the primary thread as an idle thread whose stop reason is `requires_action`:

```json
{
  "type": "session.thread_status_idle",
  "id": "sevt_01ABC...",
  "session_thread_id": "sthr_01DEF...",
  "agent_name": "code-reviewer",
  "stop_reason": {
    "type": "requires_action",
    "event_ids": ["sevt_01XYZ..."]
  }
}
```

Here the `code-reviewer` agent on thread `sthr_01DEF...` is blocked on one pending event, `sevt_01XYZ...`.

The reply depends on the kind of request. A permission request gets a `user.tool_confirmation` event carrying `tool_use_id`. A custom tool call gets a `user.custom_tool_result` event carrying `custom_tool_use_id`. After you post either one, the server delivers it to the right thread automatically.